**Q: Pro plan, Claude Code. Sonnet 4.6 isn't in the list of models. Bug?**

It isn't a bug. Anthropic removed Claude Sonnet 4.6 from the Claude Code model list on three plans: Pro, Max, and Ultra. On those plans it stopped being selectable in Claude Code as of December 17, 2026, and your Pro plan is one of them. The recommended replacement is Claude Sonnet 5.5, which you can select by typing `/model` in a session and choosing it from the menu. Claude Code on Team and Enterprise plans was not affected by the removal, so Sonnet 4.6 remains available to people on those plans.